Agents in self-hosted Claude Managed Agents can lose their web tools with no error, while agents that name a web tool and keep it on get refused by the server. Both outcomes follow from one configuration change, which is the fix for an `anthropic-messages` model gateway that doesn't accept web tools. Such a gateway can cause the new release's model calls to fail when upgrading from 0.16.0 or earlier. The change is the removal of every `web_tools` setting.